A junior economist covering Germany asks for a rates dashboard by typing a country code. He then remembers that inflation curves are looked up by currency, and he worries that he was supposed to supply one.

He does not need to for Germany. In its first step, the `/macro-rates` command of the LSEG Financial Analytics Plugin (in Anthropic's anthropics/financial-services repository) maps the chosen country to a currency. The mappings it lists are US to USD, DE to EUR, GB to GBP and JP to JPY.

The currency matters later in the workflow: the real rate step calls the `inflation_curve` tool for the currency, while the yield curve step uses the country's government curve. When he runs

```
/macro-rates DE
```

the country DE maps to EUR, and the inflation curve is requested for the euro.